**Q: The log file for my MCP server in Claude Desktop is full of lines. It captures stderr, so those are all errors, right?**

Not necessarily. In Claude Desktop's log directory, a file named `mcp-server-SERVERNAME.log` does contain the stderr output from the named Model Context Protocol (MCP) server. Stdio servers may use stderr for all of their logging, though, so these files are not limited to errors. Read what the lines say before concluding that something has failed.

You'll find these files in `~/Library/Logs/Claude` on macOS, `%APPDATA%\Claude\logs` on Windows and `~/.config/Claude/logs` on Linux. For general logging about MCP connections and connection failures, check `mcp.log` in the same directory.